**Q: One of our users typed `/feedback` in a Code session in Claude Desktop on third-party. Did that send the whole conversation to Anthropic?**

No. In Claude Desktop 20.3155.0 or later on third-party (3P), **Send feedback** or `/feedback` in a Code session saves a report as a file, and Claude Code doesn't send the report to Anthropic. Claude Code writes what the user typed and the session's transcript to a zip file in `~/.claude/feedback-bundles/`, with known API keys and tokens removed. If the session ran over SSH, that zip file is on the remote host instead of the user's device, so look there for it.